Polling a Claude Managed Agents session until it reaches a certain status before sending is generally unnecessary, since new events can be queued whenever the client has them. Only two situations limit this: a call is pending on the client (`stop_reason: requires_action`), or the session has hit its spending cap and paused (`budget_reached`). Outside those, the SDK method `client.beta.sessions.events.send()` can be used at any point.